Exporting documents from a Reader library and checking on that export are handled by separate tools in Claude. A user's Reader documents are exported with `reader_export_documents`, and the status of the export is retrieved with `reader_get_export_documents_status`. Both are among the 22 tools exposed by the Readwise plugin listed in the Claude marketplace.